### Live feed or periodic check: what are my options for session events?

*I'm sketching two clients for Claude Managed Agents with the TypeScript SDK: a terminal UI that shows activity as it happens, and a scheduled job that looks in now and then. Do both have to use the same call?*

Each has a method of its own under `client.beta.sessions.events`. The terminal UI wants `stream`, a live feed that you consume with `for await`. The scheduled job wants `list`, which is for polling.

```typescript
// Live
const stream = await client.beta.sessions.events.stream(session.id);
for await (const event of stream) console.log(event.type);

// Polling
const events = await client.beta.sessions.events.list(session.id);
for (const event of events.data) console.log(`${event.type}: ${event.id}`);
```

A stream can fail, or end without an error before the turn is over, so the UI should reconnect until it reads the status that ends the turn.